**Which projects build in a cloud session without installing a toolchain?**

A Maven or Gradle project finds OpenJDK 21 waiting in a Claude Code cloud session, and a Composer project finds PHP 8.3. Projects that use bundler can draw on Ruby 3.1, 3.2, or 3.3, with gem and rbenv present too. For native code, the VM has GCC, Clang, cmake, ninja, and conan. Rust work is covered by rustc and cargo, and Go arrives with module support. These are the pre-installed languages that accompany Python and Node.js in cloud sessions.